**The `decision` object in a Claude Code `PermissionRequest` hook**

In the output of a Claude Code `PermissionRequest` hook, `decision` is an object nested under `hookSpecificOutput`. It holds `behavior`, which is allow or deny, and it also holds `updatedInput`, which rewrites the tool's input. The following response approves the request and sets the command to `npm run lint`:

```json
{
  "hookSpecificOutput": {
    "hookEventName": "PermissionRequest",
    "decision": {
      "behavior": "allow",
      "updatedInput": {
        "command": "npm run lint"
      }
    }
  }
}
```